**Upgrading from research preview**

Upgrading from research preview is the procedure to read first if an organization already has a research preview MCP tunnel in claude.ai, ahead of the standard Claude Enterprise setup. The tunnel's own page reveals whether it is one. Any of three signs marks it: a **Beta** badge, a **Beta token**, or the absence of a **Connect tokens** section.